`advisor_20260301` is the `type` of the advisor tool in Claude Platform's beta Messages API (POST `/v1/messages`). A definition also needs `name: "advisor"` and a `model` field, which is required. Seven further fields are optional: `allowed_callers`, `cache_control`, `caching`, `defer_loading`, `max_tokens`, `max_uses` and `strict`. In the example, `MODEL_ID` is a placeholder for a real model identifier.

```json
{
  "type": "advisor_20260301",
  "name": "advisor",
  "model": "MODEL_ID"
}
```